**`permissionDecision: "deny"` in a `PreToolUse` hook**

`permissionDecision` set to `"deny"` is how a Claude Agent SDK `PreToolUse` hook, a callback that runs before a tool call, blocks that call. The field sits inside a `hookSpecificOutput` object, next to `hookEventName`, which takes the input's `hook_event_name`, and `permissionDecisionReason`, which carries an explanation. In a Python callback whose first parameter is `input_data`, the return value looks like this:

```python
return {
    "hookSpecificOutput": {
        "hookEventName": input_data["hook_event_name"],
        "permissionDecision": "deny",
        "permissionDecisionReason": "Cannot modify .env files",
    }
}
```